**Q: Claude-SearchBot: what is it for, and is there a downside to disallowing it?**

Claude-SearchBot is the Anthropic robot that works on search quality. It navigates the web and analyzes online content specifically so that search responses for users are more relevant and more accurate.

Disallowing it can cost you something. With Claude-SearchBot disabled on your site, Anthropic's system cannot index your content for search optimization. Your site may then be less visible in user search results, and it may also be represented less accurately there. Claude-SearchBot is separate from ClaudeBot, which collects potential training content, and from Claude-User, which fetches pages for user questions, so you can make a different choice for each.